**I'm on the Pro plan, I live in the US and my card is a US one. A friend said that's enough to use Link payments in Claude Duet, and that I don't need a higher plan. Is she right?**

She is. The Claude changelog entry of October 21, 2026 says that Link in Claude Duet is available on Pro, Max, and Ultra plans in the US, with a US payment method. Pro is one of the three plans named, and you meet the other two conditions by being in the US and having a US payment method. Link is Stripe's digital wallet, and this beta feature lets Claude Duet pay with it for purchases you approve. To connect it, select the Plugins icon in Claude Duet, then Payments, then Link.